Every Agent Skill carries exactly one `description`, a field in the YAML frontmatter of its `SKILL.md` file. An Agent Skill is a package of instructions and files that Claude can use for a task, and Claude may have 100+ of them available at once. It picks the right one by reading these descriptions. The field therefore has to hold enough detail for Claude to determine when this particular Skill should be selected. How the work is carried out, the implementation detail, goes in the rest of `SKILL.md`.